**Our team keeps almost everything it knows in Notion. If I add the Notion connector to Claude, can I ask questions and get answers drawn from our own material?**

Yes, that is one of the key features named in the Notion connector's Claude marketplace listing, under the heading "Find answers in your workspace." According to the listing, the connector searches your pages and your databases, so that the answers you get are grounded in your team's knowledge. The search covers both kinds of content, database entries as well as ordinary pages. Among the connector's listed tools are `notion-search` and `notion-fetch`.